**Attach error codes and what they leave behind**

Attach error codes, such as `storage_not_attachable` and `human_review_on_with_external_storage`, appear in `error.details.error_code` when an Admin API request fails to attach a customer-owned Amazon S3 bucket to a workspace. They belong to Enterprise Frontier Safeguards, which is in beta. A request that fails with one of the documented codes changes nothing, with one exception: its `message` may list changes that were saved. Read the code for the cause and the `message` for any saved changes.